**Q: Does adding the Lifesight connector also install Lifesight's Claude Code plugin? Do I need that plugin?**

It isn't bundled with the connector, and you don't need it. Lifesight's listing in the Claude marketplace describes its Claude Code plugin as optional and says that it is distributed separately. The connector is the piece that links Claude to your workspace in the Lifesight marketing measurement platform and supplies 22 tools for measurement and budget planning. Its stated requirements are an existing Lifesight account and access to a populated workspace. Anyone who wants the Claude Code plugin has to get it apart from the connector.